**I assumed only the winning configuration needs repeated eval passes in a Claude API latency search, since the current setup is a known quantity. True?**

The baseline, meaning your current setup, is held to the same standard. A measured latency search asks for three full passes for each result and three for the baseline, with the final re-run counted as one of them.

You usually don't have to buy these separately, because a pass run to remove kept changes one at a time counts toward the total for every configuration it includes, and the baseline is in every pass. If a result ends the search with fewer than three full passes, report it as provisional.